# Troubleshooting: did my scheduled task run in Claude Desktop on 3P?

**Symptom:** A scheduled task, meaning a prompt saved with a schedule in the Claude tab or the Code tab of Claude Desktop on third-party (3P), seems to have produced nothing.

**1. Look at the sidebar.** Every Claude tab task that is turned on has a row of its own there. The row carries a mark if the latest run failed, is waiting for you, is unread, or is still running, so you don't need to open the run.

**2. Read the status.** The **Scheduled** page in either tab, and the page of the task itself, show how the latest run went. Examples include **Last run failed, will try again**, **Needs input**, **Waiting for you to sign in**, and **Didn't run**.

**3. If a one-time task is missing from Code's list, change the view.** The **Scheduled** page in the Code tab hides a one-time task after it finishes. Open the page's sort menu and select **Include completed** to see it.

**4. Don't read silence as failure.** A desktop notification normally appears when a run finishes, fails, waits for you, or can't start. There are two ordinary reasons for seeing none. You may have turned notifications off, or a recurring task's run may have found nothing new, in which case Claude can end the run without notifying you.

**5. Escalate with evidence.** When these checks don't explain the result, use the diagnostic report for your support request. It includes a section named **Scheduled tasks**.